Once a month, a community theater's ticketing developer returns to the same agent session to extend a seating analysis. Since the working files tend to be missing by then, he has set a phone reminder to poke the session every few days.

His stack is a Docker Compose deployment of self-hosted Claude Managed Agents, where a `/workspace` volume has an idle limit. A setting controls it: `CMA_SANDBOX_WORKSPACE_KEEP` in the `.env` file, with a default of 7 days. A monthly rhythm leaves the session idle far longer than that, so raising the limit in `.env` fits his schedule better than a reminder.

Pausing the agent is no substitute. Idle time can keep counting during a pause, and the next check after unpausing, hourly or at a restart, can delete a volume past the limit. Kubernetes deployments use a different setting, `dispatcher.retentionDays`.